What does the client see when a memory store won't mount in a self-hosted Claude Managed Agents environment, where your own worker executes the tools? It sees very little. The worker gives up on the item it just claimed and marks that work as failed, yet the session produces no error event to announce this. Code that watches only for error events therefore misses the problem. What remains visible is the session's state: it is `idle`, and its stop reason reads `requires_action`.